**We rely on strict mode and are considering on-demand tool loading. I know the prompt cache survives, but what about grammar caching?**

On Claude 5.5 and earlier models, grammar caching survives too. For those models, `defer_loading` has no influence on how the strict mode grammar is constructed: the Claude API builds the grammar from the complete list of tools, whether a given tool is deferred or loaded from the start.

When the model later discovers a deferred tool through tool search, that tool was already part of the list behind the grammar. You keep the grammar cache, and you keep the prompt cache as well, because deferred tools stay out of the system-prompt prefix.